**Decision guide: is Claude's text editor tool the right fit?**

Modern code editors already include AI assistants, which raises the question of when a developer would use the text editor tool in the Claude API. The tool is built into Claude and lets it work with files and directories in the way a person uses a standard text editor. The questions below help with the choice.

**Does your application need to edit files programmatically?** This is one of the tool's main uses. A program that must change files as part of its own operation can give Claude the tool.

**Are you working where no full-featured code editor is available?** The tool is valuable in such environments.

**Do you want file editing inside a product that already runs on Claude?** The tool integrates file editing directly into a Claude-powered application.

**Do the supported operations cover your task?** Claude can use the tool to view a file or directory, view a chosen range of lines, replace text, create a new file, and insert text at a specific line.

**Are you prepared to write the file-handling code?** This is the cost of adoption. The built-in part of the tool is its schema, meaning the description of the operations that Claude can ask for. The implementation that performs those operations comes from you.

When one of the first three answers is yes and the last two are also yes, the tool fits. It lets you reproduce much of what an AI-powered code editor does inside your own application, and it gives you fine-grained control over how Claude interacts with your file system.